**Remove cap in Linked billing**

**Remove cap** deletes the monthly spend cap that a customer set for one particular app. A member with the Admin or Billing role reaches it on the Claude Console's Linked platforms page by clicking the app and then **Edit spend cap**. Afterward the app uses the customer's default cap, or has no cap when no default exists. The same roles manage that default under **Default spend cap**, using **Set default** or **Edit**. Linked billing is in beta on Claude Platform.